If the logs from a Java application's Claude API client show too little, one change in the shell raises the detail:

```bash
export ANTHROPIC_LOG=debug
```

That value selects the more verbose logging of the Anthropic Java SDK. The less verbose choice is `info`, which is enough to enable logging. Either value is assigned to the same environment variable, `ANTHROPIC_LOG`.